**Q: I've used function tools with named arguments like `a` and `b`. What argument shape does a LlamaIndex ReAct agent send when the tool wraps a query engine?**

It sends one key, `input`, whose value is a plain-text question. A `QueryEngineTool` exposes a query engine (RAG over an index) as a tool, and the "Action Input" line of the agent's trace shows what the tool receives. In the Claude Cookbook's LlamaIndex ReAct agent tutorial (Python, March 2, 2024, configured with Claude Opus 5.5), a call to the `lyft_10k` tool looks like this:

```
Action: lyft_10k
Action Input: {"input": "What was Lyft's revenue growth in dollars and percentage in 2021 compared to 2020?"}
```

This matches the tool's description, which says "Use a detailed plain text question as input to the tool." The tutorial's calculator tools, by contrast, receive `a` and `b`.